Ski patrol radio summaries feed a resort's lift-status board. The Java class behind it has a field that must stay hidden from other packages, plus an accessor called `queueMinutes()` that skips the usual `get` prefix. The developer wants Claude to fill both without renaming anything.

The Claude Java SDK's structured outputs feature derives a JSON schema from the class, and by default it takes `public` fields and `public` getters while leaving non-`public` ones out. Jackson's `@JsonProperty` covers both problems. On a non-`public` field or getter, it includes that member in the schema. On a getter with a non-conventional name, it is the annotation to add to the method.

```java
static class LiftStatus {
    @JsonProperty
    String liftName;

    private int queueMinutes;

    @JsonProperty
    public int queueMinutes() { return queueMinutes; }
}
```

It cannot make a property optional. `@JsonProperty(required = false)` has its `false` ignored, because class-derived schemas require every property.